Marisol builds indie games and works mostly in graphical tools. She often has several Claude Code sessions going side by side, one on menu code, one on save files and one on a physics bug. Tracking them across terminal windows feels awkward to her, and she would like to look over everything outside the terminal.

The desktop app covers this: it offers Claude Code users a desktop view of all their parallel sessions. Marisol can use that view for her overview.

The command-line checks remain useful for narrower questions. Running `claude agents` opens agent view, a research preview that shows background sessions and which ones need input, while `/tasks` lists what is running in the background of the current session only. However she watches them, several sessions running at once multiply token usage.